The `capacity-plan` skill of Anthropic's Operations plugin, found in the knowledge-work-plugins GitHub repository, organizes planning along three dimensions: People, Budget and Time. Under People it looks at four items: available headcount and skills, current allocation and utilization, planned hires and their timeline, and the capacity of contractors and vendors.